`put --block "Sourcing events" --entry <event id>` is the command the supplier-quote-request skill, in the Claude for Manufacturing plugin, uses to update a sourcing event on the Open work page. The `## Sourcing events` block holds one `###` heading per event, and the command replaces that event's entry in place:

```
put --block "Sourcing events" --entry <event id>
```

Every other block and file on the page stays as it was.